Lucía, a hobbyist automating her garden sensors, copied a tool-server example from a blog post. She installed the newest library, and the import lines in the example name a package that is not in her project.

The SDK v2 guide in Anthropic's mcp-builder skill warns that most published examples and training data show v1 code of the MCP (Model Context Protocol) TypeScript SDK, and that such code must be translated before use. The imports are the first thing to change, because v1 shipped as `@modelcontextprotocol/sdk` and v2 as `@modelcontextprotocol/server`:

| v1 import path | v2 import path |
|---|---|
| `@modelcontextprotocol/sdk/server/mcp.js` | `@modelcontextprotocol/server` |
| `@modelcontextprotocol/sdk/server/stdio.js` | `@modelcontextprotocol/server/stdio` |

After translation, the top of Lucía's file reads:

```typescript
import { McpServer } from "@modelcontextprotocol/server";
import { serveStdio } from "@modelcontextprotocol/server/stdio";
```